# Federation issuers and what archiving one involves

Workload identity federation (WIF) in the Claude API depends on trust in an outside identity provider (IdP). The organization records that trust as a federation issuer: a registered external OIDC identity provider that it accepts for the RFC 7523 jwt-bearer grant. The API represents the record as a `BetaFederationIssuer` object.

The link between the record and a JSON Web Token (JWT) is the `issuer_url` field, which has to be identical to the token's `iss` claim. A near match does not count. An issuer named `github-actions`, for example, has the `issuer_url` value `https://token.actions.githubusercontent.com`.

An organization archives an issuer with the Archive Federation Issuer endpoint, one of the Claude API's beta organization endpoints:

```
POST /v1/organizations/federation_issuers/{federation_issuer_id}/archive
```

The caller needs an OAuth access token with the `org:admin` scope, since Admin API keys are not accepted here. On success, the response body is the `BetaFederationIssuer` object for that issuer.

Federation rules limit when the call can succeed. A rule references an issuer, and a rule counts as live until it has been archived. As long as a single live rule points at the issuer, the archive request is refused with HTTP 400.

Editing the rule so that it points somewhere else is not possible, because a rule's issuer cannot be changed. That leaves an administrator two ways forward: archive the referencing rules first, or recreate them against another issuer. In both cases the condition for archiving is the same, namely that no non-archived rule still references the issuer.